A developer at a real-estate listings company wants a quick look at an agent's revision history: which revisions exist and when each was created. She would like to skip copying an identifier from one command into the next.

Agents in Claude Managed Agents (beta) have versions, and Anthropic's `ant` CLI lists them with `ant beta:agents:versions list`. Two lines chain the lookup for the first agent in the list:

```sh
FIRST=$(ant beta:agents list --transform id -r --max-items 1)
ant beta:agents:versions list --agent-id "$FIRST" --transform '{version,created_at}' --format jsonl
```

In the first line, `--transform id -r` yields a bare ID and `--max-items 1` limits the result to one agent, so `FIRST` holds a single value. The second line passes it as `--agent-id`, keeps just the `version` and `created_at` fields, and prints one JSON object per line.